# Access to chat, file, and project content in the Compliance API

The Compliance API gives compliance reviewers programmatic access to what people in a Claude Enterprise organization create in claude.ai: chats, file uploads, projects, and project attachments. Reviewers can retrieve this content and delete it. The endpoints support eDiscovery (electronic discovery) exports, data loss prevention (DLP) enforcement, and account-deletion responses. Only Claude Enterprise organizations can use them. Transcripts of sessions in apps such as Cowork and Claude Code belong to a different part of the Compliance API, session transcript retrieval.

## Keys and scopes

Two scopes control access:

| Scope | Needed for |
|---|---|
| `read:compliance_user_data` | Retrieving chats, files, and projects |
| `delete:compliance_user_data` | The delete endpoints, in addition to the read scope |

Both scopes exist only on a Compliance Access Key, which is created in claude.ai and has the form `sk-ant-api01-...`. An Admin API key, recognizable by the prefix `sk-ant-admin01-...`, cannot call the chat, file, project, or attachment endpoints. A request authenticated with one receives 403 Forbidden.

## What content is available

A correctly scoped key can retrieve only what still exists. Chat, file, and project content is kept for as long as the organization's retention policy allows. A chat becomes hard-deleted in either of two ways: someone deletes it through the Compliance API, or the organization's retention window expires. After a hard delete, the chat cannot be retrieved.

A user's own deletion in claude.ai works differently. The message content, attached files, tool-generated files, and artifacts are removed with the chat, apart from some documented exceptions, yet the chat stays in the list with a value in `deleted_at` and an empty `name`. Its messages are still returned, without their content.